**Do effort levels tuned on Claude Opus 5.5 transfer to Claude Opus 5.6?**

*We spent weeks picking an effort level for each pipeline on Opus 5.5. The level names look identical on 5.6, so can we copy our choices over?*

The values will be accepted, but the results may differ. Claude Opus 5.6 and Claude Opus 5.5 have the same five effort levels, and `medium` is the default on both. A given level, however, doesn't mean the same amount of thinking on each model, and the API returns no error to alert you to that difference.

Treat the tuning as something to repeat. Start at `medium` on Claude Opus 5.6, test several levels on your own tasks, and choose per pipeline from those results.